**Q: After closing a matter in litigation-legal, I figured I should delete its entry from the log so it stops cluttering my status reports. Is that the way to keep things tidy?**

No, leave it there. In the `litigation-legal` plugin from Anthropic's claude-for-legal repository, `_log.yaml` is the portfolio ledger, with one entry per matter, and it is the source of truth for portfolio state. The plugin's README does advise keeping the log clean, but closed matters are meant to stay in `_log.yaml` as searchable history. They won't crowd your reports either: `/portfolio-status`, the command that rolls up risk, deadlines and staleness across the log, filters closed matters out of active rollups by default.